**Glossary: five terms for controlling the Claude SDK tool runner**

The tool runner is a beta helper in the Python, TypeScript, C#, Go, Java, PHP and Ruby SDKs that runs Claude's tool calls and drives the request and response cycle with the Messages API. These terms describe how control passes between the runner and your code.

**Loop body.** The code you write inside the iteration over the runner. It executes after a response has arrived and before the next request leaves, so it can read the response message and alter the runner's state.

**Automatic append.** The runner's default bookkeeping. After a turn that contains tool calls, it adds the assistant message and the tool results to its own history and sends another request. A response with no tool calls ends the loop.

**Taking over message history.** Modifying the runner's messages from inside the loop body, by a method that varies between SDKs. Developers do this to throw away a response and resend the turn, to slip in a follow-up message, or to construct the tool result themselves. Once the body returns, the runner checks for such a change, and if it finds one, it omits the automatic append and proceeds with your state exactly as you left it.

**Takeover call.** A method that tells the runner you are managing history. Python has `append_messages()`. TypeScript has `pushMessages()` and `setMessagesParams()`, along with `runner.params` for reading the current request parameters.

**Message thread.** A feature that the runner uses by default wherever message threads are available. Running without a thread is also possible. In the rare event that output doesn't match its schema, some streams in a thread finish with an API error.